A developer on a podcast production tool meant to let each agent run spend up to twenty-five dollars. She typed `"25"` into the spending limit, and the run paused far sooner than she expected.

The cause is the unit. A session budget in Claude Managed Agents (beta header `anthropic-beta: managed-agents-2026-04-01`) is a hard spend cap, and its `max_list_cost.amount` is expressed in minor units, meaning cents. Her `"25"` was therefore 25 cents. The value is an integer written as a JSON string: `"2500"` means $25.00 and `"4000"` means $40.00. To convert, she multiplies the dollar figure by 100 and sends the whole number in quotes. The fragment she wanted in her raw HTTP `POST /v1/sessions` body is:

```json
"budget": {
  "type": "limit",
  "max_list_cost": { "amount": "2500", "currency": "USD" }
}
```